**We reach Claude through AWS but our storage team prefers Google Cloud Storage. Workable for EFS?**

*We use Claude Platform on AWS. I assumed any supported bucket works anywhere.*

That combination isn't supported. Enterprise Frontier Safeguards (EFS, in beta) writes its safety data to a bucket that you own, and the bucket's provider is decided by where you use Claude:

| Where you use Claude | Bucket provider |
| --- | --- |
| Claude Platform | Amazon S3 or Google Cloud Storage |
| Claude Platform on AWS | Amazon S3 |
| Claude Models on Google Cloud (Anthropic managed) | Google Cloud Storage |

On Claude Platform on AWS, your bucket has to be in Amazon S3. Only Claude Platform, the Claude API set up in the Claude Console, gives you a choice between the two providers.